**Question:** Our C# service gets `user.id` on its Claude API spans. The TypeScript service, sending the same baggage entry, doesn't. What does TypeScript need?

**Answer:** Two extra registrations. Every Anthropic SDK other than C# needs the W3C baggage propagator registered with OpenTelemetry, since the propagator is what writes your key-value baggage into the request headers. TypeScript additionally needs a context manager registered. After those, inspect the value itself: an ID with an email address in it gets dropped by the API, so use an opaque one. Separately from any code fix, the API doesn't set `user.id` for organizations that have a HIPAA or FERPA data-handling restriction with Anthropic.